A developer at a puzzle-room company wants a replay screen showing the exact plan the agent coded, each command it issued, and what every helper handed back while testing clue chains.

Claude Managed Agents doesn't expose those three things. With dynamic workflows (beta), the agent writes a workflow, a program that runs many agents and combines what they return, and a workflow run executes it. The client doesn't see the workflow's code. It doesn't see the tool calls the agent makes to start and manage runs, or the result each thread returns to the workflow.

One gap has a remedy: the developer can ask the agent for the workflow. For progress, the replay screen can draw on the session's events, such as `workflow_run.phase_started`, `workflow_run.phase_ended` and `workflow_run.status_ended`.